Twenty-four tools, spanning organization, module, field, layout, user, record and note operations, make up the tool list of one Claude marketplace entry for CRM work. The list opens with Get_Organization and ends with Update_User. The entry that offers this set is the Zoho CRM MCP server, whose listing calls it an "MCP Server for Zoho CRM Workflows".